**Q: A tool call event on my primary stream has `session_thread_id` filled in. Do I need to echo it back so my reply reaches the right subagent in Claude Managed Agents?**

No, clients do not send it back. In Managed Agents (beta), a set `session_thread_id` on an `agent.custom_tool_use` or `agent.mcp_tool_use` event means the event was cross-posted from a subagent's thread to the primary thread's stream. For a custom tool, this surfaces the tool use, and for an MCP tool, it surfaces the permission request. On a thread's own events the field is empty.

The value is informational only, because the server routes your reply by the call's id. A `user.custom_tool_result` is routed by `custom_tool_use_id`, and a `user.tool_confirmation` is routed by `tool_use_id`.